**What counts as "raw bytes in `body=`" for the Anthropic Python SDK upgrade?**

*I was told to check for it before moving `anthropic` from 0.x to 1.x. I see no `b"..."` literals, so can I skip it?*

A literal is only one of three forms. The pattern to review is a `body=` argument whose value is `bytes` on a `client.get`, `client.post`, `client.put`, `client.patch` or `client.delete` call:

```python
body=b"..."            # bytes literal
body=text.encode()     # result of .encode()
body=payload           # variable holding bytes
```

Search for `body=` on those five methods and trace each value to its type, since the variable form is invisible to a search for literals. Only calls on the Anthropic client count; a `client.post` on some other library's client is unrelated.